**End-to-end process plugin (Claude Cowork)**

The end-to-end process is one of the two shapes that a Claude Cowork plugin takes. It suits work with many sequential steps: the skills for each step are packaged together so the whole process runs as one. A monthly-close plugin, for example, can hold separate skills for pulling the actuals, building the variance table and drafting the board memo. Anyone on the team who installs it gets the entire process.